**The basic "newest widget wins" election works in my MCP App demo. What else do I need to think about before production?**

The basic supersession election, in which copies of a widget in a Claude conversation compare a server-minted key over `BroadcastChannel`, covers the common case. A production widget accounts for four more things:

- **Channel scope under a fixed `ui.domain`.** Setting `_meta.ui.domain` on the resource can let the origin be shared across conversations and tabs.
- **A server key that arrives late.** The `toolresult` event that carries the key can be slow to arrive.
- **Caching the key across remounts** of the widget.
- **Requests dropped by a custom `postMessage` bridge**, if your widget uses one.